**Protected health information and EFS traffic on Amazon Bedrock**

*I always understood that once a BAA is signed with the cloud provider, any service on that cloud can handle PHI. Surely Enterprise Frontier Safeguards on Bedrock follows the same logic?*

It doesn't. Traffic that includes protected health information (PHI) must stay out of Enterprise Frontier Safeguards (EFS) on Amazon Bedrock, which is in beta. Holding a Business Associate Agreement (BAA) with your cloud provider makes no exception: the rule applies with or without that agreement. A BAA with Anthropic doesn't open a route either, because EFS on Bedrock is not currently available to an organization whose company has one. Before sending a workload through EFS on Bedrock, confirm that its traffic contains no PHI.